**Q: Our device is already sold commercially, so I figure the FDA Clinical Protocol Template in the anthropics/healthcare clinical-trial-protocol skill doesn't need us to say anything about its market status or our small tweaks. True?**

No. Section 6.1.1 of that template, Study Intervention Description, asks for both. The protocol should indicate whether the study intervention is commercially available and whether it is being used in accordance with its approved labeling. For a device, the protocol should also note whether any modifications have been performed for the study. A marketed device that your team has altered for the trial would therefore have its commercial availability, its use relative to the approved labeling, and those modifications all stated in 6.1.1.